Wedding planners use an assistant that browses venue sites and also writes to a calendar through the company's own tool. To fix one rejection, the developer stamped the same label onto every tool reply, and now the calendar replies are the ones refused.

With the Claude API's browser use tool (`browser_toolset_20260801`), here on `claude-opus-5-6`, the `toolset_name` field belongs on exactly one kind of `tool_result`: those answering a browser member call such as `left_click`.

```json
{
  "type": "tool_result",
  "tool_use_id": "toolu_01EgTXj1FjE2FCTt2zNFWLao",
  "toolset_name": "browser",
  "content": [{ "type": "text", "text": "Clicked element ref_5." }]
}
```

The value must be exactly `"browser"`, on error results as well. Leaving it out or sending another value causes an `invalid_request_error`, and so does putting `toolset_name` on a result whose call wasn't a member call. The calendar results should go back without the field.